**Auto-approving weld inspections from photos**

*Manufacturing engineer, fairly new to the Claude API. If Claude Opus 5.6 says a weld photo looks fine, can the part ship automatically? We need zero misses.*

A zero-miss requirement is the kind of job that needs a person in the loop. Don't use Claude for tasks that demand perfect precision, or for sensitive image analysis, without human oversight. Claude Opus 5.6 and other Claude models might make mistakes on low-quality or rotated images, and their localization and counting outputs are approximate.

Always review and verify Claude's image interpretations carefully, above all in high-stakes use cases like this one. Let an inspector check Claude's reading before the part is released.